Priya produces a weekly interview podcast recorded over Zoom. When Zoom tells her server that a recording is ready, the follow-up work can take a while, yet Zoom expects an answer almost at once. How can she do slow work without keeping Zoom waiting?

The Zoom plugin's production webhook server example, in the anthropics/knowledge-work-plugins repository, separates the reply from the work. After the signature is verified, it schedules `handleEvent(event, payload)`, the async function that routes events to handlers, inside `setImmediate(...)`. A `.catch` logs any error from that work. The server then sends status 200 immediately so that Zoom gets its response within 3 seconds.

```javascript
setImmediate(() => {
  handleEvent(event, payload).catch(error => {
    console.error('Error handling event:', error);
  });
});

// Respond immediately (within 3 seconds)
res.status(200).send();
```

Priya's download logic belongs in the handler for `recording.completed`, which runs without delaying that reply.